**Q: I was told the only way to get Claude Code's screen reader output is to pass a flag at every launch. Is there really no way to make it stick?**

That advice is incomplete. The `claude --ax-screen-reader` flag lasts for one session, but a settings entry turns screen reader mode on permanently. Open your Claude Code settings file at `~/.claude/settings.json` and add `"axScreenReader": true`. A file containing only that entry looks like this:

```json
{
  "axScreenReader": true
}
```

Claude Code must be version 2.1.181 or later for screen reader mode. In v2.1.206 and later, the first line of a session enabled this way reads `[Screen Reader Mode: on via settings]`.